Weights, also called parameters, are billions of numbers organized into large matrices inside a language model. To predict the next token, the model runs its input through them in a long chain of matrix multiplications, which yields a probability for every token in its vocabulary, and it picks from the top. Lydia Hallie's July 7, 2026 article on Claude Code gives an example. After this input:

```
const x = await
```

a well-trained model puts high probability on `fetch` and near-zero probability on `banana`.